**Q: I've been running paid search for years, and my assumption is that a campaign created through the Opus Growth plugin goes live the moment I confirm it. Correct?**

That is mistaken for the platforms whose starting state the listing describes. The Claude marketplace listing for Opus Growth says that new campaigns on Google Ads, Meta Ads, Microsoft Advertising and ChatGPT Ads start paused. LinkedIn Ads works slightly differently: new campaigns there start as drafts. So on those four platforms a newly created campaign exists in a paused state, and on LinkedIn it exists as a draft, and in neither case is it running when it is first created.